**How the Ralph Loop plugin starts a loop in Claude Code**

Ralph Loop is a development method built on continuous AI agent loops: the same prompt goes to an agent again and again so that the agent can improve its work over repeated passes. Geoffrey Huntley describes the idea as "Ralph is a Bash loop", a simple `while true` that keeps feeding a prompt file to an agent. The Ralph Loop plugin in Anthropic's anthropics/claude-plugins-official GitHub repository brings the technique into Claude Code without an external Bash loop.

The entry point is a slash command, `/ralph-loop`. Its definition lives in `plugins/ralph-loop/commands/ralph-loop.md`, and its description reads "Start Ralph Loop in current session". The wording is literal, since the loop runs inside the Claude Code session the user already has open.

Starting the loop is the job of a setup script. The command file runs that script and hands it the arguments the user typed:

````markdown
```!
"${CLAUDE_PLUGIN_ROOT}/scripts/setup-ralph-loop.sh" $ARGUMENTS
```
````

After that block, the command file speaks to Claude directly. It asks Claude to work on the task and describes what will happen at the end of each pass: "When you try to exit, the Ralph loop will feed the SAME PROMPT back to you for the next iteration." According to the plugin's README, a Stop hook in `hooks/stop-hook.sh` is the piece that blocks the exit and returns the prompt.

Because the prompt stays fixed, progress has to carry over some other way. The command tells Claude that it will find its earlier work in files and in git history, and that this record is what allows it to iterate and improve from one pass to the next.